# Message Batches API: ZDR status is "not eligible"

The Message Batches API, Claude Platform's feature for running many Messages requests asynchronously, is marked not eligible for zero data retention (ZDR). The reason lies in how it works: asynchronous processing requires storage, and the feature has a retention period of 29 days. That period matches the 29 days after a batch's creation during which its results can be downloaded.